Sample team context (a "Team Context" heading, a 2-week sprint cycle and a daily 9:30 AM standup) is printed by an `echo` command in Anthropic's create-cowork-plugin template. The text refers to `~~project tracker`, a placeholder standing for the user's connected tracker. This is the entry:

```json
{
  "type": "command",
  "command": "echo '## Team Context\n\nSprint cycle: 2 weeks. Standup: daily at 9:30 AM. Use ~~project tracker for ticket management.'",
  "timeout": 5
}
```

It is the only item in a `hooks` array paired with `"matcher": ""` under the `SessionStart` key, in `hooks/hooks.json` of the `engineering-workflow` example plugin.